No price change and an automatic move: those are the terms Anthropic gave to people subscribed to Claude's Max 20x plan when it renamed that plan on October 30, 2026. The changelog put it this way: "If you're on Max 20x, you move to Ultra automatically, with no price change." The plan those subscribers land on is called Ultra.